The cold-start-interview skill of the privacy-legal plugin, in anthropics/claude-for-legal, requires a review step before the practice profile is written. Claude is told to list the questions that were skipped or answered with placeholders, especially the three seed documents and the data processing agreement (DPA) positions, and to ask whether the user wants to fill them now. Silent gaps are never allowed, so each `[PLACEHOLDER]` should reflect a deliberate choice to skip. If the DPA template or the reference privacy impact assessment (PIA) was skipped, the profile carries the note `[POSITIONS UNTESTED]` for downstream skills.